A freelance developer named Tomás is days away from submitting a tutoring app with built-in Zoom calls. Much of his iOS code was adapted from notes he wrote months ago, and he wonders whether the class and method names in them can still be trusted.

The Meeting SDK iOS preflight runbook in the partner-built Zoom plugin for Claude says not to assume so. It warns that SDK and API names can drift by version, and it tells developers to validate current names against the docs or raw docs before release.

For Tomás, that means comparing each name he uses with the official pages the runbook lists, https://developers.zoom.us/docs/meeting-sdk/ios/ and https://marketplacefront.zoom.us/sdk/meeting/ios/annotated.html, or with the raw docs paths it lists in the repo, `raw-docs/developers.zoom.us/docs/meeting-sdk/ios/` and `raw-docs/marketplacefront.zoom.us/sdk/meeting-sdk/ios/`.